**My understanding is that the Gainsight Community MCP lets me check moderation and leaderboards without getting a data export made first. Correct?**

That matches what the Claude marketplace listing says. The Gainsight Community MCP, published there as the Gainsight (Customer Communities) plugin, connects a Gainsight Customer Community to Claude. Its listing states that you can "review moderation queues, browse leaderboards, and audit community structure without waiting on a custom export." So besides the two tasks you mention, the listing names a third, auditing how the community is structured. Among the plugin's listed tools are admin_moderation_overview and admin_community_structure, whose names correspond to the moderation and structure tasks.